Shared AWS accounts are permitted for Enterprise Frontier Safeguards (EFS, in beta) customer-owned storage: several Amazon S3 buckets can sit in one account, even when they serve different Anthropic organizations. Every organization must have a separate bucket and a separate KMS key, and every bucket gets its own stack, or its own folder when you use Terraform. The exposure comes from other people in the account. Anyone able to create IAM roles, or holding wide Amazon S3 and AWS KMS permissions, can read Transcripts and Safety Case files, delete files, and cut off Anthropic's access.